**How much room do I get for the explanation when my Inference hooks server says no?**

*I drafted three paragraphs of policy background for blocked Claude requests. Too long?*

Far too long. With Inference hooks (available only to Claude Enterprise organizations), Anthropic sends each governed request to your AI security server, an HTTPS service you run, and your server answers allow or deny. On a deny, the `deny_reason` text you return is shown to the person whose request was blocked, and it is truncated at 500 characters. Three paragraphs would be cut off before the reader reached the useful part. Address the user directly, keep it under 500 characters, and lead with the step they can take to get the request through.